**Claude Platform OAuth: safe to treat the endpoints as stable?**

*We've integrated plenty of OAuth providers, and the contract never moves once it's published. I assume Claude's is the same and we can ship to production and forget it?*

That assumption doesn't hold for Claude Platform OAuth while it is in beta. Three things can change during the beta period: the endpoints, the parameters, and the behavior of the service. Anthropic also warns that it might not be suitable for production use. An integration that works today, whether for sign-in or for Linked billing, may therefore need edits later in the beta. Weigh that warning when you decide whether to launch on it, and expect to revisit your back-end routes if the service changes.